**Raw bytes and compaction after the major-version bump**

To send a bytes payload with the `anthropic` Python SDK 1.x, pass it as `content=`; the 0.x habit of handing bytes to `body=` breaks. To keep compaction in a Claude API application on 1.x, use server-side compaction. The SDK option that 0.x code set for it, `compaction_control`, breaks in the upgrade and has to be replaced.

```python
content=b"raw data"      # 1.x way to pass bytes

compaction_control=...   # breaks on 1.x; use server-side compaction
```